`DlpWebhookTransportError` and `DlpWebhookBlockedError` share the `webhook_error` category in Claude Enterprise Inference hooks, and neither counts toward the circuit breaker that stops enforcement. The transport error means the connection to your AI security server failed or dropped before a complete answer arrived. Causes include a hostname that didn't resolve, a refused or reset connection, a failed TLS handshake, or a network problem on Anthropic's side. The blocked error means nothing was sent, because the endpoint URL isn't `https://` on port 443 or can't be parsed.